**Q: Our engineers use SMS codes as a second factor for production agent systems. Good enough?**

Not according to Anthropic's "Zero Trust for AI Agents" guide, which says SMS-based codes do not meet the bar for its Foundation level. Wherever human authentication is in the loop, the default should be phishing-resistant two-factor authentication (2FA), meaning FIDO2 or passkeys.

The guide asks for more on production systems and sensitive internal tools. Credentials there should be bound to attested hardware, so that stolen credential material cannot be exported from a compromised host. This hardware binding applies to calls between production services as well as to human-to-service calls.